Verbosity bias appears among the LLM-judge checks in `audit.md`, the audit checklist of Anthropic's eval-audit-and-sweep skill in the cwc-workshops GitHub repository. The checklist states that, when nothing controls for it, a model acting as an eval's judge reliably prefers longer answers even if the extra length adds nothing. Claude is asked to look for either of two controls: a rubric that tells the judge not to reward length for its own sake, or outputs that are length-normalised.